**What survives when a reply breaks off**

Daniel writes a tool that drafts property listings for an estate agency. He wonders what happens if something goes wrong midway through a streamed reply: is everything received so far lost, and how does his code find out?

In the Anthropic TypeScript SDK, a `for await` loop over a failing stream first yields the events that arrived before the failure and then throws the error. Daniel therefore collects events inside the loop and wraps the loop in `try`/`catch`. By the time the `catch` block runs, his array holds what came in before the stream failed.

```ts
import Anthropic from '@anthropic-ai/sdk';

const anthropic = new Anthropic();

const stream = anthropic.messages.stream({
  model: 'claude-sonnet-5-6',
  max_tokens: 1024,
  messages: [{ role: 'user', content: 'Draft a listing for a two-bedroom flat.' }],
});

const received = [];
try {
  for await (const event of stream) {
    received.push(event);
  }
} catch (error) {
  console.error(error, received.length);
}
```